`pdftotext -bbox-layout` is a poppler-utils command that extracts a PDF's text together with bounding-box coordinates. Its output is XML, and that XML contains precise coordinates for each text element. The pdf skill's REFERENCE.md in Anthropic's anthropics/skills repository describes this form of extraction as "essential for structured data" and writes the result for `document.pdf` to `output.xml`.

```bash
pdftotext -bbox-layout document.pdf output.xml
```